Asking students to improve an AI's output, or to compare different AI systems, puts the attention on a product. That product still reveals the collaboration skills of the student who made it. In the Teaching AI Fluency course on Claude Academy, assignments of this kind are called outcome-based, as distinct from process-based and reflection-based assignments.